**Firewall changes take us weeks. If Anthropic adds a new hostname for Claude Enterprise MCP tunnels, do we get caught out?**

Anthropic gives notice before it adds a hostname, so a network that filters by hostname can allow just the names its deployment uses and update the list when notified. To avoid that work for the tunnel client (`tunnel-client`), allow the wildcard `*.relay.anthropic.com` in place of `elm.relay.anthropic.com` and `maple.relay.anthropic.com`. With the wildcard in place, an added hostname that it covers needs no firewall change. The wildcard replaces only those two tunnel client entries. Other hostnames that your deployment uses, such as `api.anthropic.com` for the setup component, still need to be allowed.